To keep things simple, Ravi's Model Context Protocol (MCP) server for a warehouse broadcasts every change alert to every connected listener. A handheld scanner app cares only about tool changes, yet it receives prompt and resource alerts too.

SEP-2575 ("Make MCP Stateless", Final, created 2025-06-18) makes every notification type on the `subscriptions/listen` channel opt-in. The client MUST explicitly request each type in the required `notifications` field. If a field within `notifications` is omitted or set to `false`, the server MUST NOT send notifications of that type. The scanner app might send:

```json
"notifications": { "toolsListChanged": true, "promptsListChanged": false }
```

For this subscription Ravi's server sends only `notifications/tools/list_changed`. Prompt alerts are excluded by `false`, and resource alerts are excluded by omission. He needs to filter per subscription instead of broadcasting.

As a historical record, SEP-2575 defers to the current MCP specification for authoritative requirements.